**`EnvironmentWorker` from claim to cleanup**

`EnvironmentWorker` creates, fills and deletes every memory store directory on a self-hosted Claude Managed Agents host. When it claims a work item whose session has stores attached, it makes a directory for each store under `/mnt/memory/` and downloads the contents, authenticating with the work item's per-session `secret`. At session end it removes those directories. The class ships in the Python, TypeScript and Go SDKs; the `ant` CLI worker and the C#, Java, PHP, Ruby and Rust SDKs don't mount stores. A killed worker skips the removal.